Activating a skill brings in its `SKILL.md` body, but the other files in the folder stay unloaded until they are required. Executable code in `scripts/`, documentation in `references/` and static material in `assets/` are all examples of content that an agent pulls in on an as-needed basis. Agent Skills treats these files as the resources level, the last of the three levels of progressive disclosure.